**Q: With Windsor.ai for Web Analytics, /traffic-report compares this month with the same month last year and lists top search queries too, yes?**

Neither part is right. The /traffic-report command in the Windsor.ai for Web Analytics plugin for Claude shows website traffic by channel for the last 30 days against the 30 days before, measured in sessions, users, engaged sessions and key events. Top queries come from a separate command, /seo-report, which builds an organic search report from Google Search Console. That report lists top queries and pages, movers, and pages with high impressions and low CTR (click-through rate).